**How an MCP client learns which authorization server to use**

A Model Context Protocol (MCP) client facing a protected server has to find out which authorization server issues tokens for it, and the MCP server has to announce that information. The 2026-07-28 authorization specification, which applies to HTTP-based transports that support authorization, makes one standard mandatory on both sides: servers implement it and clients rely on it for discovery. The standard is RFC 9728, OAuth 2.0 Protected Resource Metadata.